**How do I install the security-guidance plugin from the terminal?**

*First time adding any plugin to Claude Code, so exact steps would help. I want it on for all my projects.*

The security-guidance plugin comes from the official Anthropic marketplace. Start Claude Code by running `claude` in your terminal, then enter this at the Claude Code prompt:

```text
/plugin install security-guidance@claude-plugins-official
```

A panel opens. Choose **Install for you (user scope)**, which makes the plugin load in every new local session you start on this machine. You know the install has finished when the message `Plugin is now active.` appears. From then on, the plugin runs automatically and has Claude review its own code changes for vulnerabilities. These steps are for the terminal; installing works differently in the desktop app, the VS Code extension, and cloud sessions.